**Is checking `stream.Err()` enough when I accumulate?**

*Seasoned Go dev, tidying a Claude integration. I discard the return value of `message.Accumulate` and test `stream.Err()` at the bottom. Good enough?*

You're one check short. Accumulating, in the Claude API Go SDK, means feeding each streamed event into an `anthropic.Message` to build the full reply, and the pattern tests for errors in two places. `message.Accumulate(stream.Current())` returns an error, which you inspect on every iteration. `stream.Err()` is inspected once, after `for stream.Next()` has ended.

```go
message := anthropic.Message{}
for stream.Next() {
    if err := message.Accumulate(stream.Current()); err != nil { // each event
        log.Fatal(err)
    }
}
if err := stream.Err(); err != nil { // after the loop
    log.Fatal(err)
}
```

The `stream` here comes from `client.Messages.NewStreaming(ctx, params)`, with `defer stream.Close()` following it.